**If body injection is disabled, does Anthropic remove the placeholder from the payload before sending?**

No, it goes out untouched. With an `environment_variable` vault credential in Claude Managed Agents (beta), the sandbox holds an opaque placeholder in place of your secret. When that placeholder sits in a location that `injection_location` has disabled, it is neither replaced nor stripped, and the third-party service receives the literal string.

That gives you a short diagnostic. If the service sees the placeholder, check two settings on the credential. First, confirm that the part of the request carrying it (`header` or `body`) is enabled in `injection_location`. Second, confirm that the destination host is covered by `allowed_hosts` in the credential's `networking`. One of those two explains the literal placeholder.